**Q: Does holding a cached prompt for an hour cost more than holding it for five minutes? I'm on Claude Opus 5.5, and the part I reuse is about 400 tokens.**

Yes, the longer duration has a higher write price. Prompt caching rates for Claude Opus 5.5 (`claude-opus-5-5`), per million tokens (MTok), are as follows:

| Operation | Price |
| :---- | :---- |
| 5-minute cache write | $5 / MTok |
| 1-hour cache write | $8 / MTok |
| Cache read | $0.20 / MTok |

The read rate is 5% of this model's $4 base input price; that percentage differs on some other Claude models.

Your bigger obstacle is length. The minimum cacheable prompt on Claude Opus 5.5 is 512 tokens, and a 400-token prompt falls short of that threshold.